**The thread list as a check on refused tool results**

The session's thread list in Claude Managed Agents (beta) tells you what to do when a tool result for a workflow run thread's call returns 400. Find that thread and read its status: `terminated` means the result was too late, so discard it. A workflow run is an execution of a program the agent wrote to run many agents. Tool confirmations behave differently, since a late one returns 200, which doesn't show that the tool ran.